Before adding a key to a Claude Code configuration, check which file accepts it. Four locations hold settings: `~/.claude/settings.json`, `.claude/settings.json`, `.claude/settings.local.json`, and whatever the organization deploys. In the same order, these are called the `User`, `Project`, `Local` and `Managed` scopes. Every key has a scope naming its permitted files, and when all four locations are permitted the scope reads `Any file`.